Every time a yoga studio's class-booking agent starts, the application sends it a first message reading "here is the calendar token, keep it private." The developer wants a cleaner way to supply that token.

Claude Managed Agents (beta, header `managed-agents-2026-04-01`) provides vaults for this. A vault holds secrets for an agent, and every secret belongs in one. Keys stay out of messages, system prompts and agent definitions alike, so moving the token from the first message into the system prompt would not fix the problem.

The developer stores the token in a vault and passes the vault's ID when creating the session or the deployment. The field is `vault_ids`, spelled `vaultIds` in Java, `vaultIDs` in PHP, `VaultIds` in C# and `VaultIDs` in Go. Environment variable credentials, one kind of vault credential, are not available with self-hosted sandboxes.